**Questions and answers on vaults in Claude Managed Agents (Anthropic PHP SDK)**

*My agent declares an MCP server. Where does its login go?*
It goes in a vault, not on the agent. In Claude Managed Agents, a beta feature called through `$client->beta` in PHP, a vault is the object that stores credentials for MCP servers, such as an OAuth credential for Slack's server or the credential for GitHub's. The agent names the server without any auth, and each session brings the credentials along by passing `vaultIDs: [$vault->id]` to `$client->beta->sessions->create`.

*How do I make one, and can I tag it with my own user ID?*
Give it a display name and put your identifier in `metadata`:

```php
$vault = $client->beta->vaults->create(
    displayName: 'Alice',
    metadata: ['external_user_id' => 'usr_abc123'],
);
echo $vault->id . "\n"; // "vlt_01ABC..."
```

*How do I recognise a vault ID in my logs?*
Vault IDs start with `vlt_`.

*Does the token for a mounted GitHub repository belong in the vault too?*
No. Mounting a repository is done with a session resource, an entry in the session's `resources` array, and that entry carries its own token. Its four keys are `'type' => 'github_repository'`, `url` (for instance `https://github.com/org/repo`), `mount_path` (for instance `/workspace/repo`) and `authorization_token`, a GitHub token of the `ghp_...` kind. The vault's part in a GitHub integration is the credential for the GitHub MCP server, so a session that uses both the mount and the server has credentials in two places.

*Which call archives a vault?*
The `archive` method, with the vault ID as its argument:

```php
$client->beta->vaults->archive($vault->id);
```